**Q: My understanding is that closing a matter in the regulatory-legal plugin archives it and the files survive. Can you confirm before I run it?**

Your understanding is correct. In claude-for-legal's regulatory-legal plugin, `/regulatory-legal:matter-workspace close <slug>` moves the matter's folder from `matters/<slug>/` to `matters/_archived/<slug>/` and logs the close date in `history.md`, the matter's dated log. The slug is the matter's short name. The skill's description of `close` says "never delete," and its notes state that archiving is not deletion: closed matters remain readable for retention and conflicts purposes. Both paths are under `~/.claude/plugins/config/claude-for-legal/regulatory-legal/`. As an example, this command archives one matter:

```
/regulatory-legal:matter-workspace close vendor-xyz-nda
```